**We host self-hosted Claude Managed Agents on GKE. For a restore, how do I map sessions to sandboxes and see which ones are newer than the backup?**

List them with custom columns, using the environment's namespace after `-n`. The general Kubernetes form is:

```bash
kubectl -n cma get sandboxclaims -o 'custom-columns=NAME:.metadata.name,SESSION:.metadata.labels.anthropic\.com/session-id,SANDBOX:.status.sandbox.name,CREATED:.metadata.creationTimestamp'
```

On Google Kubernetes Engine (GKE), make two adjustments. Write `sandboxes` where the command says `sandboxclaims`, and read the sandbox's name from the `NAME` column. Other clusters take it from `SANDBOX`. `SESSION` comes from the `anthropic.com/session-id` label, and `CREATED` shows the creation time, which helps you pick the sandboxes whose `/workspace` files need copying.